"It isn't doing anything," says Omar, watching his literature-review agent climb past 160,000 tokens with automatic summarizing switched on. The token chart looks the same as before his change.

That is expected with Claude API compaction (the `compact_20260112` context edit, beta `compact-2026-01-12`). Context grows as it would without context management until it passes the trigger value. Omar's trigger is:

```python
"trigger": {"type": "input_tokens", "value": 180_000}
```

The research-agent example in the Claude Cookbook (published March 20, 2026) used the same 180,000-token trigger. The first batch of file reads, about 165K tokens, stayed under it and was left uncompacted, so the run tracked the unmanaged baseline. The second batch pushed context past the trigger, compaction fired, and the following turn ran with 5,635 tokens of context. For an earlier summary, Omar can lower `value`, down to the 50K minimum.